Claude Haiku 5.5 offers a 1M-token context window and a 128K max output on the synchronous Messages API, at prices starting from $0.10 for input and $0.50 for output per million tokens. Its effort parameter defaults to `medium` on the Claude API, and its reliable knowledge cutoff is June 2026. Thinking is listed as "Adaptive". Claude Mythos 5.1 is labeled "Adaptive (always on)", and Haiku 5.5 lacks that qualifier.